**Okay, so I'm new to this and I keep seeing that the Claude API's workspace service account endpoints want some kind of admin OAuth token. Where does that token actually come from?**

There are two ways to get it. The first is to log in from the command line while asking for the `org:admin` scope:

```
ant auth login --scope org:admin
```

The second is a workload identity federation (WIF) rule, which can also supply the token. Either route yields the OAuth access token with the `org:admin` scope that the Claude API's Service Account Workspace Member endpoints (List, Create, Get, Update and Delete) require. An Admin API key is not a third option: these endpoints do not accept one as a substitute.